**Decision guide: reviewing a Zoom Probe SDK integration**

The questions below help a reviewer check an app that uses Zoom's Probe SDK for diagnostics. The answers draw on the environment-variables reference in the probe-sdk skill of the partner-built Zoom plugin, a Claude plugin in the GitHub repository anthropics/knowledge-work-plugins.

**Can the diagnostics come before the parts of the app that depend on authentication?** Yes. The plugin's reference calls the Probe SDK suitable as a lightweight preflight page before auth-sensitive flows, and the reason it gives is that no OAuth credentials are required.

**Does the app insist on Zoom OAuth values before running core diagnostics?** If it does, remove that requirement. For core Probe diagnostics, the guidance is not to require `ZOOM_CLIENT_ID`, `ZOOM_CLIENT_SECRET`, or account-level OAuth tokens.

**Who decides how long a probe runs?** The developer's product policy does. The optional `.env` key `PROBE_DURATION_MS` holds the probe duration in milliseconds, and its defaults align with SDK guidance.

**Who decides the connect timeout?** Product policy settles this as well. The optional `.env` key `PROBE_CONNECT_TIMEOUT_MS` holds the probe connect timeout, also in milliseconds.

**Has the app set optional URLs for the probe runtime's JS or WASM loader?** If so, compare them with the package version. A JS/WASM mismatch is the risk that the reference names, and its advice is to keep optional URLs and versioning aligned with the package version.